**Two checks on copied values files before running Helm**

A Kubernetes move to self-hosted Claude Managed Agents 0.20.0 can go wrong visibly or invisibly. The visible case is a failing `helm upgrade`, which happens when one of the copied server or sandbox values files lacks `release: 0.20.0` at its top level. The invisible case is Helm reporting success while the previous images keep running, which happens when a copy still pins them through `image.tag`, `image.reference` or `image.references`.